**Q: To drop one participant's video, I assume the Zoom plugin's Windows Video SDK example destroys their window and then unsubscribes. Is that the order?**

It's the reverse. In the example from anthropics/knowledge-work-plugins, `VideoCanvasManager::UnsubscribeFromUser()` first calls `canvas->unSubscribeWithView(hwnd)`, passing the same window that was used for the subscription, and destroys that window afterward. The user is removed from both of the manager's maps, `m_userCanvases` (user to canvas) and `m_userWindows` (user to window), and `UpdateLayout()` then rearranges the remaining videos. If the user has no window in `m_userWindows`, the method does nothing.

```cpp
if (canvasIt != m_userCanvases.end()) {
    IZoomVideoSDKCanvas* canvas = canvasIt->second;
    if (canvas) {
        canvas->unSubscribeWithView(hwnd);
    }
    m_userCanvases.erase(canvasIt);
}

// Destroy window
DestroyVideoWindow(hwnd);
m_userWindows.erase(it);
```